An email or a text message is how a traveler hears that a tracked price has fallen or that a tracked seat has become available. Those two channels are the ones named in the Claude marketplace listing for the plugin that does the monitoring, SlickTrip, which searches flights, hotels and seats and watches the prices a user has set alerts on.